**Questions and answers: checking and reusing Claude's genomic analysis outputs**

*What kinds of files does Claude produce from differential expression data?*
The adult-versus-pediatric liver example on Claude Academy gives a concrete set. Claude created a heatmap covering the top 50 genes from each group and a comparison of pathway enrichment between the two groups. It also produced a detailed summary of gene statistics, a full pathway analysis with complete pathway details, and a pathway summary table of summary statistics.

*Can those files be changed after Claude creates them?*
Yes. They are fully editable. Heat maps, pathway comparisons and summary documents can all be downloaded, and work on them can continue in the researcher's preferred tools.

*How can a researcher check the methods behind a heatmap or enrichment result?*
By asking Claude directly in the conversation. The requests "show me the code" and "explain your analytical approach" both bring out the computational methods. The researcher can then confirm that Claude chose statistical methods appropriate for the type of data uploaded.

*Why ask for the methods if the results already look plausible?*
There are two benefits. Seeing the approach builds confidence in the results, and it prepares the researcher to explain the analysis to reviewers. Someone reporting that a pathway is strongly biased toward pediatric samples can describe how that result was computed.

*What order makes sense before sharing a figure?*
One practical sequence is to request the code or the explanation first, verify the statistics, and then download the heatmap and tables for editing.